**What you pay for when Claude summarizes a conversation on demand**

Producing a conversation summary costs money and counts against rate limits in the same way an ordinary request does. Reusing it is different: a follow-up request that includes the signed summary block incurs no further compaction charge. This is the billing rule for on-demand compaction in the Claude Messages API, where an application sends the `compaction` parameter (beta header `compact-2026-09-04`) and receives a summary block instead of a reply. To see the summarization call's usage, look in the response's `usage.iterations` for the `compaction` entry.